**Is CMEK required, and how do I get it enabled?**

*First week administering our Claude organization. Do we have to supply our own encryption key? And if we want to, where do we start?*

You don't have to. Customer-managed encryption keys (CMEK) are optional. The feature lets you create a key in your own AWS KMS, Google Cloud KMS, or Azure Key Vault, which Anthropic then uses to encrypt certain data at rest. If you want it, the first step is getting in touch with your Anthropic account team, which is how CMEK gets turned on for an eligible organization. The setup itself also calls for a specific role, such as Organization Admin on Claude Platform.